**`skills_enabled`**

In the effective organization settings of the Claude Compliance API (`GET /v1/compliance/organizations/{organization_id}/settings`), the Boolean `skills_enabled` covers two things: whether members can use skills in Claude, and whether Claude Code can sync skills and plugins from Claude. A false value has limits. Claude Code can still use skills and plugins on a member's computer, and plugins can still work in some organizations.